**I'm fairly new to the Claude API. Do I have to opt in or request something to get the higher rate limits from the June 26, 2026 change?**

You don't. Anthropic's June 26, 2026 change, which raised Claude API rate limits and reorganized usage tiers into Start, Build, and Scale, required no action from organizations. The announcement put it this way: "You don't need to do anything, and you can check your tier and current limits in the Claude Console." So if you are curious which of the three tiers your organization is on, or what rate limits currently apply to it, the Claude Console is the place that shows both.